**New to Managed Agents here. How do I put a cost limit on a session from Python, and how do I confirm it took?**

Pass a `budget` field to `sessions.create`. Claude Managed Agents uses the `managed-agents-2026-04-01` beta header, and the parameter needs `anthropic>=0.121.0`. This example assumes an existing agent `analyst` and environment `env`, and caps the session at ten cents, because `amount` is in cents:

```python
session = client.beta.sessions.create(
    agent=analyst.id,
    environment_id=env.id,
    budget={
        "type": "limit",
        "max_list_cost": {"currency": "USD", "amount": "10"},
    },
    initial_events=[
        {
            "type": "user.message",
            "content": [{"type": "text", "text": "Write a competitive landscape brief on the observability platform market."}],
        }
    ],
    betas=["managed-agents-2026-04-01"],
)
print(session.budget.max_list_cost.amount)
```

The cap you configured is available afterwards as `session.budget.max_list_cost`. Creation is the only time a budget can be attached.